**Before a turn on Claude Sonnet 5 I delete the mid-conversation system messages from our database. A reviewer objected. Why?**

Filter the request, not the stored conversation. Claude Sonnet 5 doesn't accept `role: "system"` messages, so leave them out of its requests only, and put any instructions and tools still in force into that request's top-level `system` and `tools`. The messages stay in storage, and when the conversation returns to a model that accepts them you send the full history again.

This is the one exception to sending the same `messages` to every model on the Claude API. The pair diff from `prefix_diff.py` can flag these switch pairs; when the omitted system messages are the only difference, that is not a real finding.